`pptx` is the id of Anthropic's Agent Skill for building presentations. With the Anthropic Go SDK, one non-beta `client.Messages.New` call loads the skill through `Container`, declares the code execution tool that skills require, and asks for the deck:

```go
skills := []anthropic.SkillParams{
    {Type: anthropic.SkillParamsTypeAnthropic, SkillID: "pptx", Version: anthropic.String("latest")},
}

response, err := client.Messages.New(ctx, anthropic.MessageNewParams{
    Model:     "claude-opus-5-6",
    MaxTokens: 16000,
    Container: anthropic.MessageCreateParamsContainerUnion{
        OfContainers: &anthropic.ContainerParams{Skills: skills},
    },
    Tools: []anthropic.ToolUnionParam{
        {OfCodeExecutionTool20260521: &anthropic.CodeExecutionTool20260521Param{}},
    },
    Messages: []anthropic.MessageParam{
        anthropic.NewUserMessage(anthropic.NewTextBlock("Create a 3-slide presentation on X")),
    },
})
```

Generated files are then fetched by the `FileID` values in the code execution result blocks.